**Q: I'm just getting started with FHIR and heard that Anthropic's healthcare plugin has sample JSON somewhere. Where is it, and what does it cover?**

Look in the `fhir-developer` skill of the Claude for Healthcare plugin, in the GitHub repository anthropics/healthcare. The file is `references/resource-examples.md`, and it gives complete JSON examples for eight common FHIR R4 resources: Patient, Observation (vital signs), Encounter, Condition, MedicationRequest, Medication, OperationOutcome and CapabilityStatement. Most of the entries also say which fields are required.

One caution applies to the whole plugin: Claude for Healthcare is experimental. It is provided as-is for evaluation against test or sandbox systems, and it is not validated for clinical use.